**Which money-saving change on the Claude API will slow my responses the most?**

*We have a spending target and a speed target, and I want to know what to be careful with.*

Batch processing. It belongs to the group called free wins, the levers that lower your bill without lowering output quality. "Free" there refers to quality only, and batching adds more latency than any other cost lever. A second one to watch is re-running failed tasks at a higher effort setting, which also lengthens the wait. Since your project cares about both spend and speed, report seconds beside dollars for each change, so that whoever approves the plan sees the added delay along with the saving.